Giving up six points of accuracy cut the cost per correct answer sharply in Anthropic's GPQA Diamond measurement. The 91% mark belonged to both Claude Sonnet 5.5 and Claude Opus 5.5. A score of 85% came at roughly a tenth of what Sonnet 5.5 cost per correct answer, and roughly a twentieth of what Opus 5.5 cost. The cheaper model was Claude Haiku 5.5, running at `medium`, its default effort.